Lucía markets a regional credit union. She has a rough campaign concept and needs finished social posts and flyers, plus an email campaign for members.

Adobe, one of the partners on Anthropic's list of Claude Design connectors, described a route for each need. For the posts and flyers, Adobe said anyone can start their concepts in Claude and use the Adobe for creativity connector to take social posts, presentations, flyers and more "from draft to done" in Adobe Express.

For the email, Adobe said marketers can turn an idea from Claude Design into a personalized, on-brand website or email campaign, ready to deliver to customers in just a few clicks, with Adobe Experience Manager and Adobe Journey Optimizer. By Adobe's account, Lucía would finish the flyers in Adobe Express and use those two products for the campaign.